`/tui` with no argument prints which renderer a Claude Code session is using: the classic renderer or fullscreen rendering, a research preview. It also serves as a diagnostic after a crash. When Claude Code has fallen back to the classic renderer because a fullscreen session failed to start, the `Current renderer` line in the command's output states that reason, and it keeps doing so for as long as the failed start is the cause.